Super Teacher, an AI tutoring platform for elementary schools, saw two headline results from using Claude, according to Anthropic's case study of the company. Its engineering and content teams became 2x more productive. In addition, 80% of the initial development work for software components was automated. The 80% figure refers to that initial stage of building components, and the 2x figure covers both the engineers and the people who create content.